**Q: We have a Swift notification service with spotty tests. How do I use Claude Code to fill the gaps?**

Follow the four-step Claude Code workflow for adding tests to uncovered code. First, identify what is untested:

```text
find functions in NotificationsService.swift that are not covered by tests
```

Second, generate the test scaffolding:

```text
add tests for the notification service
```

Third, add meaningful test cases:

```text
add test cases for edge conditions in the notification service
```

Fourth, run the tests and verify them:

```text
run the new tests and fix any failures
```

Adjust the file name `NotificationsService.swift` to match your project. In the prompts that request tests, be specific about what behavior you want to verify.